**Processor requirements for the Claude Managed Agents Compose host**

Both x86-64 and Arm machines can host self-hosted Claude Managed Agents under Docker Compose, and the expected minimum is two CPUs. A small virtual machine with one CPU falls below that minimum but has a workaround. While creating `.env`, the file that holds the stack's secrets, record the machine's CPU count in the variable `CMA_SANDBOX_CPUS`.